**`Your account or API key may still be in the config file. Run claude auth logout.`**

This Claude Code message is an authentication error. It warns that the account or the API key might remain in the config file, and it names the command to run in response:

```
claude auth logout
```

The wording says "may", so it flags a possibility rather than confirming that the credential is still stored. The error and its recovery command apply across the Claude Code CLI, the Desktop app and cloud sessions.